**Q: We connected several MCP servers and the tool definitions now eat a big share of each Claude API request. Can Claude load them only when it needs them?**

Yes. Use tool search and set `defer_loading` on the tools that are rarely used. Their definitions then load only when needed, instead of occupying every request. The break-even point is roughly 10K tokens of tool schemas. Past that size the change pays, and MCP servers reach it fast, so your setup is a likely candidate. Below roughly 10K tokens the search step is overhead, and a project with a few small tools should keep them loaded normally. Check the result against your eval as well, because deferring definitions can add discovery turns that offset part of the savings.